A shipping-container tracker sends Claude Messages API requests from Melbourne (`ap-southeast-4`) without trouble. The developer now plans a hosted agent to chase late shipments and has penciled in the same region.

Claude Managed Agents is available on Amazon Bedrock, but in fewer AWS regions than the Messages API, and Melbourne is not among them. The 14 regions are:

- Americas: `us-east-1`, `us-east-2`, `us-west-2`, `ca-central-1`, `sa-east-1`
- Europe: `eu-central-1`, `eu-north-1`, `eu-west-1`, `eu-west-2`
- Asia Pacific: `ap-northeast-1`, `ap-northeast-2`, `ap-south-1`, `ap-southeast-1`, `ap-southeast-2`

The Australian entry on that list is Sydney (`ap-southeast-2`), so the agent could run there. A region that works for Messages API calls on the `bedrock-mantle` endpoint still has to be checked against this list before an agent is planned for it.